Two prompts are competing for a sales tool that uses Claude to tag inbound emails as promising leads. The new prompt scores higher on overall accuracy, and the developer is ready to ship it. A sales rep trying it out says good leads seem to be going untagged.

Both observations can be true. In a Claude app eval, a variant that wins on accuracy may have quietly traded recall (the share of real leads caught) for precision (the share of tagged emails that are real leads). It may also have shifted the false-positive rate. A single number hides either move.

The remedy is to give each confusion-matrix metric its own report column: precision, recall, specificity and false-positive rate, beside accuracy. The developer can then see the tradeoff and decide whether missed leads or wasted calls matter more.